Coding sessions, Slack and calls are all forms of unstructured company activity. One way to make such activity legible to Claude is to record all of it in a single log that is append-only, so that it grows by additions alone. This log is described in the Code w/ Claude 2026 session called "Claude & the self-driving company".